An expired saved login in Claude is one whose password was last saved 90 days ago and can no longer be used. Saved logins are the website credentials Claude uses to sign in for you in its browser (beta, rolling out gradually on Pro, Max, and Ultra plans in the US). You can enter the password again the next time Claude tries to sign in to that site. If the login was set to "Always allow," the mode in which Claude can sign in without asking, you may need to turn that on again.